**Turning on HIPAA readiness "just to try it" before EFS**

*I'm going through settings for the Claude organization our staff uses, separate from the one serving our customers. We want Enterprise Frontier Safeguards on it soon. Can I enable HIPAA readiness now and switch it off later if it conflicts?*

Leave it off. HIPAA readiness is a one-way change: after it's on, you can't turn it off. An organization with HIPAA readiness on also can't get Enterprise Frontier Safeguards (EFS, in beta). So enabling it on your internal organization, the one for your staff's own use of Claude, would shut that organization out of EFS with no way to reverse the setting.